Check whether the opening message survived when a Claude API harness has dropped turns and the remaining `thinking` blocks fail the preserved-thinking prefix check. If it is gone along with the other oldest turns, as with the Python expression `messages[-N:]`, the `prefix_diff.py` line is `messages[0..k] removed` and the pattern is `rolling_truncation`. If `messages[0]` is intact, the latest turns are verbatim and a run of older ones vanished through keep-first truncation or keep-tail compaction, the line is `messages[i..j] removed` and the pattern is `tail_kept`. Both carry the kind `blocks_removed`.